An external repo listed in a Claude plugin marketplace can be deleted, or force-pushed past the SHA that the marketplace pinned. A scheduled nightly job detects this drift by having step 30 go through every external entry while the in-repo folder checks are skipped. The job uses the `validate-plugins` action from anthropics/claude-plugins-community, triggered on a schedule such as this one:

```yaml
on:
  schedule:
    - cron: '23 7 * * *'
  workflow_dispatch:
```

and configured with these two inputs:

```yaml
        with:
          validate-all-external: "true"
          skip-local-folders: "true"
```